**When a Slack message reaches Claude without tagging it**

Suppose you asked Claude for a summary in a Slack thread and now want to add a correction. You can simply reply, because Claude reads each reply in a thread it has joined. The same holds for a direct message between you and Claude alone: whatever you send there gets through untagged. In a channel, the way to be certain of getting an answer is to type `@Claude`. These are the mention rules of Claude Tag, the product that puts Claude in a Slack workspace.